The cookbook-audit skill in anthropics/claude-cookbooks gives a paired example for how an Anthropic Cookbook should open. The opening to avoid leads with machinery: "We will build a research agent...". The opening to use leads with the problem or the value: "Your team spends hours triaging CI failures...". The pair belongs to the skill's requirements for the introduction, a required part of every cookbook.